A 3D-printing shop's assistant kicks off slow model-slicing jobs and keeps discussing filament choices in the meantime. Its attempt to summarize the chat failed with a 400 error, so the developer added a wait for the job to complete. The error persists.

The slicing job is an async tool, so its `tool_result` block was given `status: "running"`. On-demand compaction (Claude API beta, header `compact-2026-09-04`, select models) refuses this combination: any request that sets `compaction` returns a 400 when `messages` include a `tool_result` with that status.

Waiting doesn't help, because the rule depends on what `messages` contain. While the `status: "running"` block is still there, the request is rejected, whether or not the tool has finished. Check for such blocks before sending `compaction`. A token counting request that sets `compaction` fails identically.